**Progress-update reminders for tool-calling Claude agents**

A progress-update reminder is a beta technique on the Claude API for agents that make many tool calls in a row. The application keeps a tally of steps in which Claude showed the user nothing. Once that tally reaches several steps, it appends a turn-scoped system message, meaning an instruction that lasts until the next user message, and asks Claude to report what it is doing. The delay is deliberate, since a reminder held back until silence has built up reaches Claude only when the waiting person needs news.